The `policy-monitor` skill in the privacy-legal plugin of Anthropic's claude-for-legal repository tells Claude to offer a dashboard in two cases: when a sweep surfaces more than about 10 drift findings, or any time the user asks. A drift finding is a place where the privacy policy no longer matches practice. The offer is shaped for this output, with counts by surface (policy clause, PIA or privacy impact assessment, DPA or data processing agreement, triage), counts by severity, and a sortable grid of findings showing the source artifact and recommended remediation for each.